**Q: How do I stop staff from hooking their personal accounts up to a work connector in Claude?**

Require that the connector only ever connects through managed authorization. This is one of the admin controls in Enterprise-managed auth, available on Claude's Team and Enterprise plans, where an admin authorizes a connector centrally and members connect through an identity provider or through Claude-issued auth (beta). The requirement keeps personal accounts out of work tools. Turning on managed authorization doesn't settle this by itself, because browser sign-in and Managed authorization can be on for a connector at the same time. In that case Claude tries Managed authorization first and prompts the user to sign in individually if it fails.